Frontend, backend, database and integrations are all included when a business team creates a custom internal tool with Base44, the app-building platform powered by Claude. That claim comes from the product's listing in the Claude Marketplace, which names the users as teams in big organizations: sales, HR, finance, operations and others. Those teams, the listing says, create and ship the tools by themselves.